A small firm builds a contract-drafting tool on Claude through Amazon Bedrock and sells it to other businesses. Several of those businesses have asked whether Anthropic's enterprise safeguards can be part of what they buy. The firm's developer opened the setup page titled "Enterprise Frontier Safeguards on Amazon Bedrock" and began planning from it.

That page serves a different reader. It covers using Enterprise Frontier Safeguards (EFS) on Bedrock yourself. A company that wants to provide EFS to its own customers follows a separate guide, "Offer Enterprise Frontier Safeguards on Amazon Bedrock," in place of the setup page.

The deciding question is who EFS is for. If the firm wants it for its own use, the ordinary setup page applies. Here the goal is to extend it to paying customers, so the developer switches to the "Offer" guide. EFS on Bedrock is in beta.